**Q: So I was following a Claude Code session through Remote Control, ran `/resume` to jump to another conversation, and the connection dropped. Did I break something?**

No, that can be deliberate. Claude Code 2.1.325 (November 13, 2026) changed `/resume` and `/teleport` under Remote Control to disconnect first in two situations: when the connected session has a share link, and when Claude Code can't check whether it has one. Because of the second case, you can see the disconnect even if you never shared the session. Run `/remote-control` to connect again. Expect the same sequence with `/teleport`.